Browsers accept the certificate on a language school's timetable server without complaint, because a public certificate authority (CA) issued it. The developer therefore assumes that Claude's connection to it needs only the `https://` address.

The Claude Enterprise MCP tunnel stack needs one more setting. Its proxy, `mcp-proxy`, doesn't trust public CAs by default, because `upstream.tls.include_system_cas` starts as `false`. Switching it to `true` makes the proxy trust public CAs, plus any CA that was added to the image, when it connects to `https://` routes.

```yaml
upstream:
  tls:
    include_system_cas: true
```

No `https://` route can go without a trust setting: it needs either this one or `upstream.tls.ca_file`, which points to a CA bundle mounted in the proxy's container. For the school's publicly signed certificate, the flag is enough. An existing `upstream` key is extended, not repeated, and a running install needs the change applied.